For a long time a startup's CTO gave her developers one rule: always pick the strongest model. She now wonders whether that rule still makes sense.

Bradley Axen, Head of AI Capabilities at Block, said in an October 2026 Anthropic interview that the rule had stopped holding at his company. He called the release of Claude Fable 5 a big step change in how large a problem could be taken on at once, while noting that a lot of models had since started to close the gap and that Opus was very good too. Much of Block's conversation had turned to model efficiency. Fable's frontier intelligence, he said, is most valuable on a big problem, and smaller models fill in many details of code changes. It was the first time he could remember, since Block started using LLMs for code, that the answer wasn't just "use the most frontier model 100% of the time."